**Which usage counter a pre-tool note lands in**

A cost dashboard for an agent on Claude Fable 5.1 has to attribute the notes Claude writes before tool calls, known as progress updates (beta on the Claude API). The `thinking` block type suggests they would be thinking tokens, yet they are not part of `thinking_tokens`. The displayed text is a poor guide too, as it is merely a summary. Each note is counted whole, at its unsummarized length, toward `usage.output_tokens`.